Drift in a marketplace entry that nobody is bumping stays invisible to a check that runs only at bump time. In anthropics/claude-plugins-community, that per-bump check sits inside the `bump-plugin-shas` action, which verifies the entries it is about to bump. Coverage of everything else comes from a sweep over the entire corpus, bumped entries and unbumped ones alike, and that sweep is the `owner-liveness-sweep` action.